One constant holds the whole Claude address in a bakery's order-taking service, which calls Claude Models on Google Cloud (Anthropic managed) over raw HTTP. The constant contains a workspace ID. Now the developer needs a route under `/v1/user_profiles` and assumes the same constant will serve.

This offering has two base URLs, so the service needs two constants. Most Claude API endpoints use the one that names a workspace:

```text
https://claude.googleapis.com/v1/projects/{project}/locations/global/workspaces/{workspace}/invoke
```

Three groups of routes use a URL with no workspace in it: organization-level routes under `/v1/organizations/`, user profile routes under `/v1/user_profiles`, and routes under `/v1/compliance/`.

```text
https://claude.googleapis.com/v1/projects/{project}/locations/global/claudeOrganization/invoke
```

The order-taking Messages calls stay on the first URL, and the user profile calls go to the second, where `claudeOrganization` takes the place of the workspace segment.